**Step 4 of `inspection-to-capa` when clocks cannot be aligned**

The `inspection-to-capa` chain in Anthropic's Claude for Manufacturing plugin uses step 4 to read prior tickets, inspection data and production history together on one zone-aware timeline. If the clocks of those data sources cannot be aligned, step 4 refuses to correlate them. Analysis that does not depend on time still runs, and the output states which is which.